Workspace boundaries in a Claude Console organization apply both to requests and to what requests produce. Each request to Claude runs in a single workspace, which is either the default workspace or one that was added, for example for a team. Any files and batches that the request creates stay in that same workspace.